A workflow run under dynamic workflows (beta) in self-hosted Claude Managed Agents has two parts with different access: the script that an agent wrote and the agents that the script starts. The script's interpreter cuts it off from credentials and the network. The agents run as threads of the same session, and any agent that the script defines has the tools, credentials and permission policies of the session's agent.